# Decision guide: which `oss-review` findings go to an attorney

The `oss-review` skill in the `ip-legal` plugin (Anthropic's claude-for-legal repository) classifies dependencies by license family, maps obligations to the deployment model, and flags both license-unknown packages and non-OSI packages posing as open source. Its memo is written for a lawyer, or for an engineer with attorney access. Three questions show how a package is handled.

**Which category did the package land in?** The six are permissive, weak copyleft, strong copyleft, public domain, non-OSI, and unknown. A package classified as strong copyleft goes to an attorney before the dependency ships or the code is released.

**Could the license be identified?** If not, the package is flagged "needs review." The skill does not let an unknown license default to permissive, and license-unknown packages go to an attorney under the same timing rule as strong copyleft.

**Does the copyleft trigger depend on a contested question?** AGPL's "interacts over a network," GPL-3.0's "conveying," and LGPL linking scope are the skill's examples. In that case Claude is instructed to flag the point for attorney review and to surface the factors on both sides.

The recommended actions come from five options: comply, replace, remove, seek legal review, or seek commercial license.

These escalations follow from the skill's description of itself as a first-pass classification. It says that copyleft analysis depends on the deployment model, the degree of linking and the jurisdiction, and sometimes on legal questions untested in court, notably the AGPL network phrase and GPL-3.0's patent clause. The skill's role is to report findings, and the decision belongs to the lawyer.